A task worth unconstrained token spending is what justifies `max` effort on Claude Opus 5, and demanding coding or agentic work is what justifies `xhigh`. Both lie above the default of `high` in the model's range of five levels. Savings come from the opposite end of the range. If evals show no loss of quality on a workload, stepping below the default is the main way to reduce token cost and response time, and it can be done freely. The two levels for that purpose are `medium` and `low`.